**Updating a Workspace with AWS credentials instead of a bearer token**

An AWS access key ID, secret access key and session token are the credentials in Anthropic's example for updating a Workspace on Claude Platform on AWS. The `api.anthropic.com` version of the call passes `Authorization: Bearer $ANTHROPIC_API_KEY`; the AWS version drops that line and signs the request:

```bash
curl https://aws-external-anthropic.$AWS_REGION.api.aws/v1/organizations/workspaces/$WORKSPACE_ID \
    -H 'Content-Type: application/json' \
    -H 'anthropic-version: 2026-10-21' \
    --aws-sigv4 "aws:amz:$AWS_REGION:aws-external-anthropic" \
    --user "$AWS_ACCESS_KEY_ID:$AWS_SECRET_ACCESS_KEY" \
    -H "x-amz-security-token: $AWS_SESSION_TOKEN" \
    -H "anthropic-workspace-id: $ANTHROPIC_AWS_WORKSPACE_ID" \
    -d '{"display_color": "#6C5BB9"}'
```

The scheme is AWS SigV4, which curl applies through `--aws-sigv4`.